**Q: Does looking up a plugin over the API show what's inside it, or whether a scan flagged anything? I only want to make one call if I can.**

Both appear in the example response of Get Plugin (`GET /v1/organizations/plugins/{plugin_id}`) in the Claude Enterprise Plugins API:

```json
{
  "components": [
    {"description": "description", "name": "review-pr", "type": "skill"}
  ],
  "content_scan": {
    "assessment": "warn",
    "reason": "credential_exposure",
    "status": "completed"
  }
}
```

The `components` array lists entries that each have a `name`, a `description` and a `type`; here, the one component is `review-pr`, of type `skill`. The `content_scan` object has three fields. In this example its `status` is `completed`, its `assessment` is `warn`, and the `reason` given is `credential_exposure`.